**A coding agent ran the sync and no resource was created**

Output listing planned creations does not mean they happened. In a shell that lacks a terminal, such as the one a coding agent uses, the Claude Managed Agents sync stops after printing its plan. Proceeding is the resource owner's decision, not the coding agent's, so the owner should review the `--dry-run` output beforehand. Once that person agrees, their consent is expressed by adding `--yes` to `ant apply` (Anthropic CLI 2.18.0 or later), the only way it applies changes without a terminal.